**Q: I'm new to this and want to try Claude's computer use feature. Can I just point it at my own laptop's desktop with my normal account?**

That setup doesn't meet the requirement. Computer use on the Claude API, the tool through which Claude sees screenshots and requests mouse and keyboard actions, needs a sandboxed computing environment. Typical choices are a dedicated virtual machine or a container, and either one should have minimal privileges.

Setting up that sandbox is your job, because computer use is a client-side tool: Anthropic doesn't host the desktop, and your application executes the actions Claude asks for. Create a VM or container dedicated to the task, restrict its privileges to the minimum, and have your code take screenshots and perform clicks and keystrokes inside it.